**Q: All my Claude Code requests on Opus 4.8 are being rejected. I've had fast mode on for months and it used to work fine. What changed?**

Fast mode for Opus 4.8 was deprecated on October 30, 2026 and removed on November 30, 2026. Since the removal, the API rejects Opus 4.8 requests sent with fast mode on. You have two fixes inside your session.

If you want to keep the speed, move to Opus 5.5, which needs Claude Code v2.1.280 or later:

```
/model claude-opus-5-5
```

If you would rather stay on Opus 4.8 and accept standard speed, turn fast mode off:

```
/fast off
```